**Q: With the `roll-dice` example Agent Skill, does the agent just make up a number? And would I need separate skills for a d6 and a d20?**

One skill covers both dice, and its instructions call for a terminal command that generates the random number. The body of its `SKILL.md` file offers a bash version and a PowerShell version:

```bash
echo $((RANDOM % <sides> + 1))
```

```powershell
Get-Random -Minimum 1 -Maximum (<sides> + 1)
```

`<sides>` is a placeholder. The agent replaces it with the number of sides in the user's request: 6 for a standard die, 20 for a d20. Either command yields a number from 1 to that number of sides. Tool-use reliability varies across models, so some may try to answer without running the command.